The printer needs a film festival's catalog on Friday at noon, and 900 synopses are still unwritten. The festival's developer plans to have Claude draft them in bulk and wonders whether Friday morning is soon enough to start.

Three timing rules of the Message Batches API, Claude Platform's asynchronous way to run Messages API requests, settle the schedule. Most batches complete within 1 hour. The maximum is 24 hours. Results remain available for 29 days, counted from when the batch was created.

A Friday morning start would probably work, but the 1-hour figure describes most batches and not all of them. Planning against the 24-hour maximum means submitting before Thursday noon, plus time for editing. If the synopses are wanted again for the website two months later, the developer should save them now, because the 29-day window will have closed by then.